To list all events about one security control, say `mdm_chat_required_organization`, search the attribute that received the activity's `control` field. For Anthropic Compliance API `org_security_control_attestation_updated` activities mapped to Open Cybersecurity Schema Framework (OCSF) 1.6.0, that attribute is `entity.uid`. The attestation's end date, `review_date`, is copied nearby to `entity.data.review_date`. The same object is labeled with the fixed values `Security control attestation` in `entity.type` and `99` (Other) in `entity.type_id`.